# Decision guide: which request lists telemetry destinations on your platform?

List Telemetry Destinations returns an organization's telemetry destinations, newest first, and can optionally be limited to those covering given workspaces. The path always ends in `/v1/organizations/telemetry_destinations` and the method is always `GET`. The host and the authentication depend on where you access Claude.

**If you call the Claude API directly**, use `api.anthropic.com` with your API key as a bearer token. The `anthropic-version` header is optional on this endpoint.

```bash
curl https://api.anthropic.com/v1/organizations/telemetry_destinations \
    -H 'anthropic-version: 2026-10-21' \
    -H "Authorization: Bearer $ANTHROPIC_API_KEY"
```

**If you use Claude Platform on AWS**, the host contains your AWS region, the request is signed with SigV4 from AWS credentials, and an `anthropic-workspace-id` header goes along with it.

```bash
curl https://aws-external-anthropic.$AWS_REGION.api.aws/v1/organizations/telemetry_destinations \
    -H 'anthropic-version: 2026-10-21' \
    --aws-sigv4 "aws:amz:$AWS_REGION:aws-external-anthropic" \
    --user "$AWS_ACCESS_KEY_ID:$AWS_SECRET_ACCESS_KEY" \
    -H "x-amz-security-token: $AWS_SESSION_TOKEN" \
    -H "anthropic-workspace-id: $ANTHROPIC_AWS_WORKSPACE_ID"
```

**If you use Google Cloud (Anthropic managed)**, the URL names your Google Cloud project and the `global` location, and the bearer token comes from gcloud application-default credentials.

```bash
curl https://claude.googleapis.com/v1/projects/$ANTHROPIC_GOOGLE_CLOUD_PROJECT/locations/global/claudeOrganization/invoke/v1/organizations/telemetry_destinations \
    -H 'anthropic-version: 2026-10-21' \
    -H "Authorization: Bearer $(gcloud auth application-default print-access-token)"
```

To summarize the credentials: the Claude API call uses `ANTHROPIC_API_KEY`, the AWS call uses an access key, secret key and session token, and the Google Cloud call uses a token printed by `gcloud`.